**From a simple research agent to multi-agent systems in Python**

A Python developer who wants a guided path through the Claude Agent SDK, moving from a simple research agent up to sophisticated systems made of multiple agents, can follow a set of recipes arranged along that progression. The recipes are delivered as notebooks, one Python notebook per recipe. This sequence is part of the Claude Cookbook, where it is known as the Agent SDK series.